The sandbox runtime, the `@anthropic-ai/sandbox-runtime` package, isolates the whole Claude Code process, including file tools, MCP servers, and hooks. It runs on the host operating system without a container, requires no Docker, and takes low setup effort. Start with it when you want MCP servers and hooks isolated as well as Bash, without Docker. The runtime is a beta research preview, and its configuration format may change as the package evolves.